Reader is the Azure role that the Verification Portal's setup assigns to Anthropic while you link a subscription to your Anthropic organization. Its scope is the subscription that you entered in the portal. With it, Anthropic can view that subscription's resources and their settings. The view isn't limited to configuration, because the role can also see some data, with logs as one example.